**Do `zoom` results count as images, or only full screenshots?**

Both count. In a conversation that uses the browser use tool (`browser_toolset_20260801`) on the Claude API, the image total for a request includes the screenshots and the `zoom` images in earlier tool results, not just whatever your newest result adds.

The total matters because of a threshold: when a request holds more than 20 images, a stricter per-image limit applies. Fifteen screenshots plus six `zoom` images make 21, which is past that line. Any result image over the stricter limit gets the request rejected with `invalid_request_error`. Since the API doesn't downscale toolset images, your application has to resize them before returning them.